**Q: As I understand it, Claude simply outputs the most probable next word every time. Have I got that right?**

That picture is mistaken. While generating a response to an Anthropic API request, Claude does calculate a probability for each possible next word, but it doesn't always pick the word with the highest probability. It uses a mix of probability and controlled randomness, which creates natural, varied responses. Suppose the candidates for the first word are 30% "Quantum", 23% "Great", 19% "Are", 10% "What", 10% "This", and 8% "To". "Quantum" leads, yet Claude may select another candidate such as "Great". The chosen word joins the sequence, and the process repeats for the next one.